Tomasz looks after software for a small architecture studio. A partner wants to add a site-building plugin to Claude, and before agreeing, Tomasz wants to write down which actions it offers.

The plugin in question is Website Generator by B12, found in the Claude marketplace on claude.com and powered by B12. Under the heading "Tools," its listing names a single tool:

```
generate_website
```

His record therefore needs just one entry. The name matches the purpose that the listing describes, which is creating a website or web app using AI. To start, according to the listing, the user provides a name for the project or business and a description of what to build, such as its goals and structure. Tomasz notes `generate_website` and the contact address, hello@b12.io, in case the studio has questions for B12.